Someone on a Pro, Max, Team, or Enterprise plan who wants Claude in their own copy of Microsoft Word starts at Microsoft AppSource. The listing to look for there is titled "Claude for Microsoft 365", and its "Get it now" button performs the install. What remains is opening Word, activating the add-in, and signing in with a Claude account. This sequence is the personal installation route for Claude for Word.